`response.text` and `response.content` were attributes of the object that `.with_raw_response` returned in 0.x of the Anthropic Python SDK. In v1 they became methods, and one changed its name: `response.text` is now `response.text()`, and `response.content` is now `response.read()`. The sync client is affected too, and the async client additionally awaits both calls.

```python
# sync client, v1
response.text()
response.read()

# async client, v1
await response.text()
await response.read()
```